`BetaAnalyticsInferenceGeoFilter` is a string enumeration defined in the beta organization Analytics API of the Claude platform. As its name indicates, it is the inference geo filter type, and it allows three values: `"global"`, `"not_available"` and `"us"`. All three strings are lowercase, and the middle one is written with an underscore.

```
BetaAnalyticsInferenceGeoFilter = "global" or "not_available" or "us"
```